The API key guard for Linked billing (Claude Platform OAuth, beta) is meant for a process where `ANTHROPIC_API_KEY` might be set beside a customer's OAuth access token. It adds three things to each Claude API request:

* the `user-profiles-billing-2026-10-01` beta header
* the `anthropic-user-profile-id` header, which names the customer
* `billing_policy` with `bill_to: "user_profile"`

If a guarded request goes out with the API key, it has one of two outcomes. It fails, or it bills the customer that the header names.